Background compaction differs from the Claude API compaction loop in exactly two respects. First, the compaction request, which asks Claude to summarize the history, runs while the conversation keeps going. Second, the swap of messages for the summary is postponed until the compaction block arrives. Everything else carries over from the loop: the request has the same form, the block that comes back is the same, and the rules for continuing from the summary and for handling a missing summary or an error still apply. The feature is in beta on select models under the header `compact-2026-09-04`.